A colleague signed off on a security setting at 3:04 p.m., yet the alert console at an e-bike retailer never showed it. The poller saves its last paging position between runs and always continues from there, and none of its requests had failed.

The cause is late arrival. In the Compliance API Activity Feed on Claude Platform, any Security posture activity (`org_security_control_attestation_updated`) can become queryable later than the feed's usual 1-minute indexing lag, while its `created_at` still holds the earlier time. A reader that only moves forward, whether by a saved cursor or by an advancing `created_at.gte`, has already passed that point and never sees the activity.

The remedy is to stop carrying a position across runs. On every run, set `created_at.gte` to 4 hours before now, re-read that fixed look-back window, and drop each activity whose `id` is already stored.